**Session creation fixes the `workflows` value**

`workflows`, the setting in an agent's `multiagent` block that controls dynamic workflows in Claude Managed Agents (beta), is copied into each session at the moment the session is created. Later edits to the agent don't reach that copy. Enabling or disabling the setting therefore matters only for sessions created after the update, and sessions that already exist continue with the value they started with. The setting is part of the `multiagent_20261001` type, which is unavailable on Amazon Bedrock.